Writing test fixtures for an admin console, a developer at an esports league needs the expected response when adding a plugin for Claude in Slack. His test organization is approved for a customer-managed encryption key (CMEK) and also stores its data outside the US, so two outcomes look plausible.

The Claude Tag API (beta, Claude Enterprise organizations only) resolves overlaps by order. When several restrictions on changing a Claude Tag Bundle describe an organization, the first match decides the response:

1. Restricted compliance configuration, such as zero data retention
2. Uses CMEK
3. Approved for CMEK, or such a key can't be ruled out
4. Stores data outside the US
5. Not enabled to run Claude's sessions in the cloud

Here the third entry comes before the fourth, so the fixture should expect `400` `cmek_not_ruled_out` on an add, not the `503` tied to data location.